Tomás has just installed a new plugin and has a potential client's account statements waiting on his desk, each laid out differently. He needs to get set up and then make sense of the pile.

Two skills in Anthropic's Claude for Financial Advisors plugin cover these steps. He starts with `/onboarding`, the guided first-run setup. It learns his firm, his priorities and his tech stack, then connects his tools and runs a sample demo.

With setup finished, he runs `/prospect-intake` on the statements. This skill normalizes a prospect's statements into three outputs: a summary, an analyst handoff and a what-to-expect memo. If the statements sit in a system that isn't connected, Tomás can paste or upload them, since every skill in the plugin falls back to that.